Kwame, a computer science student, has just installed a plugin so that Claude Code can check the libraries in his capstone project for security flaws. He knows the service behind it needs proof of who is asking, and he wants to know which credential to get and where to put it.

The plugin is Sonatype Guide, and it authenticates with an API token. The token comes from guide.sonatype.com. It is supplied through an environment variable with this exact name:

```
SONATYPE_GUIDE_TOKEN
```

The token matters because Sonatype Guide connects to Sonatype's hosted MCP server, which gives access to Sonatype's component database, and the token is how the plugin authenticates. Kwame obtains his token from guide.sonatype.com and sets it as the value of `SONATYPE_GUIDE_TOKEN`. With the plugin installed and the token set, he can begin asking about his dependencies.